**The "isn't available in this environment" result (Claude Agent SDK)**

When a Claude Agent SDK query ends with a result saying that a command isn't available in this environment, the name you sent was recognized, and no model turn took place. Recognition means the `/<name>` matched one of Claude Code's built-in commands, but that command can't be used in the current session. Sending `/theme` is one such case, and its exact result is `/theme isn't available in this environment.`